Ms. Okafor, a school principal, is planning a staff training day. She wonders what teachers elsewhere actually do with an AI assistant, and whether she can simply ask a question that specific and get data behind the answer.

She can put that question to Claude through the Anthropic Economic Index connector, which is available in claude.ai. Anthropic gives two example questions for the connector: which occupations use AI the most, and what kinds of tasks teachers use Claude for. The second is almost exactly hers, and the first is a broader comparison across occupations.

Both questions draw on the Anthropic Economic Index, Anthropic's measure of how AI is actually being used in the economy. Ms. Okafor asks them in plain language, with no dataset to download and no analysis code to write.